Diego, a freelance web developer, closed his terminal on Friday after Claude Code reworked a client's contact form. On Monday he sees that the rework broke validation, and he never committed anything to git along the way.

He can still go back with checkpoints, the snapshots Claude Code takes of the files Claude edits. Checkpoints are separate from git, so they don't depend on his having made commits, and they remain available when a conversation is resumed. Diego reopens Friday's session:

```bash
claude --resume
```

Once he is back in that conversation, he presses `Esc` twice to rewind to a state before the rework, or asks Claude to undo it. The restore covers file changes only, and it skips symlinked and hard-linked files.